**Q: I've lost track of what I scheduled in this Claude Code session. Is there a special command I need to memorize to see the jobs or remove one?**

You can simply ask Claude in ordinary language. To see the session-scoped scheduled tasks, try:

```text
what scheduled tasks do I have?
```

To remove one, describe it:

```text
cancel the deploy check job
```

If you prefer to be explicit, you can reference the underlying tools directly. `CronList` lists tasks with their IDs, schedules, next run times and prompts, and `CronDelete` cancels a task by its ID. The list also includes a `/loop` whose interval Claude chooses dynamically, so you can ask Claude to cancel one of those the same way.